Two Java services at a logistics company handle shipping manifests uploaded for Claude. Comparing responses, an engineer notices that the older service gets expiry information back for some manifests and not for others, and suspects a bug.

The explanation is a header. The older service still sends `files-api-2025-04-14`, the beta header from before the Claude Files API (upload a file, reference it by ID) left beta. Requests that send this header get the expiry value back only when an expiry is set on the file. In the Anthropic Java SDK that value is read with `expiresAt()` on `FileMetadata`. The way to work with expiry in Java is to call `client.files()` with no beta header, on SDK 2.56.0 or later. There `expiresAt()` is an `Optional` that is empty for a file with no expiry. The engineer's fix is to move the older service off the header.